`sum(cost_usd)` over every `vN/results.jsonl` file is the first term of cumulative spend in a `/claude-api hillclimb` run that tracks a budget while improving a Claude-powered app. Those files hold each round's per-case results. The second term is the billed `usage` recorded on failed attempts, found in each variant's `errors.jsonl` sidecar, because failed spend is still spend. The total is always computed from these files. A maintained counter that is carried from round to round is never used for it.